Most installed runtimes keep the skill folder read-only, which means a report definition cannot always be added to `reference/saved_reports.md`, its usual home. The fallback is `report-definitions.md` in the owner's working directory, and Claude tells the owner that the definition landed there, since an unnoticed failed save is no better than no save at all. Saving the spec with its creation date and cadence is what makes a report recurring under report-builder, a skill in Anthropic's Small Business plugin.